**A few of us were chatting at lunch about how the claude.ai assistant is set up, and someone claimed you can just go and read what it's told when you pick Claude Opus 4.8. True?**

Your colleague is right. Those instructions are called the system prompt, and the text that Claude Opus 4.8 uses on claude.ai and in the Claude apps is published. It sits in the release notes area of the Claude Platform docs, on the system prompts overview:

https://platform.claude.com/docs/en/release-notes/system-prompts/overview#claude-opus-4-8

The `#claude-opus-4-8` fragment at the end of the link points to this model. When you quote the prompt, describe it by the places it is stated to apply to: claude.ai and the Claude apps.